To avoid sending the same floor plan over and over, a home renovation planner uploads it once with the Files API and refers to the returned `file_id` in later requests. Paint swatches are passed as links with the `url` source type. A partner now asks for the planner to run on its own cloud platform.

The developer should check which platform that is before promising a date. Amazon Bedrock, Amazon Bedrock (bedrock-runtime), and Claude Models on Google Cloud (Google managed) accept only base64 image sources for Claude vision, so neither a URL nor a `file_id` can be used there.

On any of those three, the planner has to fetch the floor plan and swatches itself, base64-encode them, and embed them in the request body as `image` content blocks with the `base64` source type.